Hannah writes onboarding notes for new hires at a design agency. Her current instructions take two steps: register the team's plugin catalog in Claude Code, then install the plugin from it. People keep skipping the first step.

One line can replace both. In an interactive terminal session on Claude Code v2.1.275 or later, `/plugin install <plugin> --marketplace <source>` adds the marketplace at `<source>` if it hasn't been added yet, then installs the plugin or opens its details. A marketplace is the source that plugins are installed from.

```text
/plugin install formatter --marketplace your-org/your-marketplace
```

Because the add happens only when needed, the same line serves a new hire who has never seen the marketplace and a colleague who registered it long ago. Hannah should note the minimum version next to the command.